**The `anthropic-version` header on Update Service Account Workspace Member**

`anthropic-version` is an optional header of type string on the Claude API's Update Service Account Workspace Member endpoint, the call that changes a service account's role in a workspace. The example request in the API reference includes it with the value `2026-10-21`, written as a curl option like this:

```bash
-H 'anthropic-version: 2026-10-21'
```